Administering a hedge fund typically takes more manual work as the fund becomes more complex, and rules and exceptions particular to each client lengthen daily workflows. Agents can help by handling those rules, investigating exceptions, and working through complex processes, according to Anthropic's article of December 18, 2026. The business using agents this way, to absorb the work and serve growing clients faster, is Morgan Stanley Fund Services, whose agents are powered by Claude Opus 5.5.